**Approving or denying a tool call in a Bedrock session**

*Which event answers a tool permission request in Managed Agents on Amazon Bedrock, and what ID does it point to?*

That's `user.tool_confirmation`, part of the beta sessions API on Amazon Bedrock. It approves or denies a pending tool execution. The `result` field is `allow` or `deny`, and an optional `deny_message` gives context for a denial.

`tool_use_id` holds the id of the event being answered: an `agent.tool_use`, `agent.mcp_tool_use` or `agent.custom_tool_use` event whose `evaluated_permission` is `ask`. The relevant fields of a denial look like this:

```json
{
  "type": "user.tool_confirmation",
  "tool_use_id": "<id of the tool use event>",
  "result": "deny",
  "deny_message": "Use the staging folder instead."
}
```